The `version` field of an agent update request, spelled `Version` in the C# and Go SDKs, protects against overwriting a change that someone else made. In Claude Managed Agents (beta), a caller fills it with the version number from its most recent read of the agent. The API applies the update only while the agent remains at that number and answers with a 409 error otherwise. Sending the field is optional, and any value sent has to be 1 or greater.